Fallback credit, in beta on Claude Platform for models including `claude-sonnet-5-6` and `claude-fable-5-2`, allows a retry to continue a refused response on a fallback model. Thinking remains on for that continuation in a single case: the partial output ended with a result from a server tool or an MCP tool. With any other ending, the fallback model picks up the text directly.